A pagination loop that stops at the first page smaller than `limit` can miss Claude API user profiles that Anthropic has restricted or banned. When you list profiles with `enforcement_status[]=restricted` and `enforcement_status[]=banned` to find open enforcement actions, short pages and even empty pages might appear in the middle of the list. The signal that the list is finished is a `next_page` value of `null`. Send these requests without `user-profiles-2026-09-04` or an earlier user profiles beta in `anthropic-beta`, or the filter returns a `400`.